An e-learning company syncs Claude activity into an analytics store through a corporate proxy. When throttled, the job sleeps until the advertised reset time, and it crashes whenever the proxy drops a response header.

On a 429 from the Claude Compliance API, the value to honor is `retry-after`, the number of seconds to wait before the next request. It might include a small safety margin beyond the `anthropic-ratelimit-requests-reset` timestamp, so waiting only for the reset can be too short. If `retry-after` is absent, for example because an intermediary stripped it, fall back to exponential backoff that starts at 1 second and doubles up to 60 seconds. This Python helper computes the wait:

```python
def wait_seconds(headers, attempt):  # attempt starts at 0
    value = headers.get("retry-after")
    if value is not None:
        return float(value)
    return min(2 ** attempt, 60)
```

After the wait, the job retries the request.